**iCapital gave only a product id for one holding. Can't Claude work out the fund name from last quarter's brief?**

The alts-brief skill forbids that. This skill, from Anthropic's Claude for Financial Advisors plugin, notes that the alternative-investments platform iCapital may identify a position only by an internal product id, with no fund name, manager or strategy. Claude is told not to infer any of those three, whether from the id itself, from a prior brief, or from knowledge of the manager. The skill gives its reason directly: "a wrong fund name on a meeting document is worse than a missing one."